`sts:GetWebIdentityToken` and `sts:TagGetWebIdentityToken` are the two permissions a role must have when it uses the AWS CLI to request Amazon Bedrock access to zero data retention (ZDR) for end customers, your company's customers. The role has to be in the AWS account being set up and able to run the request commands. Two more prerequisites go with it. The AWS CLI must be version 2.42.0 or later, and your AWS session needs at least one hour remaining, so use a role that allows sessions longer than an hour.